The `/brand-voice:discover-brand` command in Tribe AI's Brand Voice plugin tells Claude to orient the user before doing anything else. In 2-3 sentences, without reciting the full workflow, Claude is to explain that the process will search the user's connected platforms, produce a discovery report, and then optionally generate brand guidelines and save them to `.claude/brand-voice-guidelines.md` in the working folder. The orientation also states that nothing is saved until the user explicitly approves.